Midway through creating an AWS key for her company's Claude data, the developer of a field-service scheduling app reaches screens asking who may administer and use the key. Her instinct is to tick several roles and add Anthropic as an outside account. For customer-managed encryption keys (CMEK) with AWS KMS, these screens of the Create key wizard stay empty.

On **Define key administrative permissions**, she selects no administrators, because the CMEK key policy already gives her AWS account full admin control. On **Define key usage permissions**, she selects no key users and adds nothing under **Other AWS accounts**, since the same policy grants the access that is needed.

At **Edit key policy**, she clicks **Edit**, replaces the whole policy with her CMEK key policy, clicks **Next**, and then clicks **Finish** on the Review step.